**Q: I'm new to using Anthropic's sandbox as a library rather than a CLI. What can I import from the npm package?**

The `@anthropic-ai/sandbox-runtime` package, Anthropic Sandbox Runtime (srt), exports `SandboxManager`, which is the main sandbox manager, and `SandboxViolationStore`, which handles violation tracking. It also exports eight TypeScript types: `SandboxRuntimeConfig`, `NetworkConfig`, `FilesystemConfig`, `IgnoreViolationsConfig`, `SandboxAskCallback`, `FsReadRestrictionConfig`, `FsWriteRestrictionConfig` and `NetworkRestrictionConfig`. A program that defines a configuration and wraps commands starts by importing the manager and the configuration type:

```typescript
import {
  SandboxManager,
  type SandboxRuntimeConfig,
} from '@anthropic-ai/sandbox-runtime'
```